**Q: I log every file-name search Claude Code runs, using a hook. Sometimes there's a pattern but no folder in the payload. Where is it searching then?**

In the current working directory. Searching for files by name pattern is the job of the `Glob` tool, and a `PreToolUse` hook on it receives two string fields in `tool_input`. The first, `pattern`, is the glob pattern that files are matched against, such as `"**/*.ts"`. The second, `path`, is the directory to search in. It is optional and defaults to the current working directory, so your log should treat a missing `path` as that directory.

A call that names a directory looks like this:

```json
{
  "pattern": "**/*.ts",
  "path": "/path/to/dir"
}
```